**Can I bundle my skills, hooks and MCP servers into one thing and load it in the Claude Agent SDK?**

Yes, with a plugin. In the Claude Agent SDK, a plugin is a package that can hold skills, agents, hooks (custom code that runs at key points in the agent lifecycle), and MCP servers (connections to external tools and data sources over the Model Context Protocol). Loading works by local path: you point the SDK to the place on disk where the plugin lives. So the three items you listed all fit in a single plugin, and you could add agents to the same package too. Plugins are one of the Claude Code capabilities available in the SDK for Python and TypeScript.